Aisha maintains a thin HTTP wrapper for her marketing agency's tooling, and each call gets an explicit list of headers it may pass along. She is adding a function that looks up one job in a self-hosted environment and needs to fill in that list.

For the Claude API's beta Get Work Item endpoint, `GET /v1/environments/{environment_id}/work/{work_id}`, three headers are listed, all optional:

- `anthropic-version`, a string
- `anthropic-beta`, an array of AnthropicBeta values
- `anthropic-workspace-id`, a string

The example requests set `anthropic-version: 2026-10-21` and `anthropic-beta: managed-agents-2026-04-01`, and the Claude Platform on AWS example also sends `anthropic-workspace-id`. Authentication comes on top of these: against `api.anthropic.com`, Aisha's wrapper sends a Claude API key as `Authorization: Bearer $ANTHROPIC_API_KEY`, because the environment key and the work item's `secret` are rejected.